**We inherited a Vaadin codebase, and I suspect the previous team hand-rolled things the framework already supports. A colleague says the Vaadin plugin in the Claude marketplace can review for that. Is she right?**

She is. One of the skills in the Vaadin plugin is a code review aimed at that problem: it looks for workarounds in places where Vaadin already has an API. The target is code that solves something by its own means although Vaadin offers an API for it, which matches what you suspect in your project. The Claude marketplace listing names this review skill together with others for project setup, Aura theming, visual design, form layouts and browserless UI tests.